**How is Anthropic's prompting best practices reference organized?**

*I inherited prompts written for an older Claude generation. Does the reference only teach writing new prompts, or does it help with old ones?*

It helps with both. Anthropic's prompt engineering reference covers current Claude models, including Claude 4.6 and later models and Claude Haiku 4.5, and it has three parts:

- **Model-specific guidance** shows where a single model behaves differently and what to change in your prompt.
- **General techniques** covers general principles, output and formatting, tool use, thinking, agentic systems and capability-specific tips.
- **Migration considerations** explains what to change in prompts written for earlier generations.

The third part matches your inherited prompts. API changes between models are handled separately, in the migration guides, and capability comparisons are in the models overview.